**Listing step of the developer portal**

The Listing step of the Claude Connectors Directory developer portal collects a connector's public-facing listing. It takes a server name up to 100 characters, a one-liner up to 200 characters, a description up to 2,000 characters, and one to five categories. It also takes the documentation URL, privacy policy URL, support contact, icon, and the URL slug for the listing page. The slug is permanent once published.